**We're planning our Inference hooks rollout and I've set aside two weeks to push an agent to every laptop. Is that enough?**

You can drop that task, because user devices need nothing installed or deployed. Inference hooks, available to Claude Enterprise organizations, execute on Anthropic's servers at the point after a request has left the client and before the model runs. From there, Anthropic asks your AI security server (the HTTPS service you or your vendor operate) for a verdict. That placement means every governed request is treated the same way across all the Claude products in your organization.

File checks, the beta capability for uploads, are server-side as well, but their reach is narrower: they cover only some uploads on claude.ai.